One year from the day of the switch is when a Claude Pro subscriber who moved from monthly to annual billing is billed again. For example, a person who confirms the change on March 10 is next due on March 10 of the following year. That day is the subscription's next billing date, and it is counted from the switch itself.